**Q: Is there a real case of an AI-driven attack that per-request screening would miss?**

Anthropic pointed to one when it opened Enterprise Frontier Safeguards, its misuse-detection offering for businesses, in public beta. Its September threat intelligence report described an operation against roughly fifty organizations. An AI agent divided the work of the attack among many other agents running in parallel. The agent also saved the credentials it had harvested between sessions, so the attackers could easily resume their campaign. Anthropic said that, viewed one request at a time, the attack would have appeared as separate, more benign tasks.